**How is the single-agent-loop skill organized?**

In Anthropic's single agent loop kit, `skill/SKILL.md` is the front door. It is short and points at one step file at a time, from six in `skill/steps/`:

- `00-audit.md` inventories every subagent and gives each a verdict.
- `01-baseline.md` reuses your evals, fills gaps or builds one if you have none, and scores today's system.
- `02-merge.md` merges two subagents that always run together.
- `03-fold.md` folds a subagent into a skill and tools.
- `04-as-tool.md` keeps a subagent but calls it as a tool with a structured result.
- `05-upkeep.md` shrinks the prompt, prunes skills and settles ownership.